Daniel built an inventory tool quickly and kept its protections simple while a few beta users tried it. Real customers now depend on it, and he does not know where the code falls short.

Anthropic's Founder's Playbook for building an AI-native startup tells Launch stage founders, whose products are entering production, to make security and compliance a product workstream. The first step is to assess current status by using Claude Code to scan the codebase against the specific compliance frameworks and standards that the target market requires. The playbook gives SOC 2, GDPR and HIPAA as examples, and the frameworks Daniel scans against are whichever ones his own market calls for.

According to the playbook, the scan surfaces both vulnerabilities and compliance gaps. It argues that vulnerabilities that were theoretical at MVP become real exposure once users depend on the product in production.